**A pre-launch conversation about a Claude Enterprise MCP tunnel**

Two engineers met before deploying an MCP tunnel in Claude Enterprise. Dana ran the network, and Imran would operate the tunnel stack, the software that connects to the tunnel and passes requests to the company's MCP servers.

**Dana:** What do you need from my team?

**Imran:** The tunnel's network requirements come in three parts: hostnames, ports and forward proxy settings. I'd like to check all three with you. Separately, the stack's own proxy reaches MCP servers over IPv4 only. By default it allows just the RFC 1918 private ranges, and it logs `IP validation failed` for an address outside an allowed range. Another range can be allowed.

**Dana:** Once traffic goes through a tunnel, is the security question closed?

**Imran:** No. The security model for these tunnels has two halves: what a tunnel protects, and what remains. We should go through the second half as carefully as the first.

**Dana:** What happens if setup goes badly on launch day?

**Imran:** There are two setup repairs. I can run setup a second time, or I can revoke a certificate authority, a CA, that isn't in use. The CA signs the server certificate that identifies our proxy to Anthropic. A tunnel can have only 2 CAs, counting expired ones that nobody revoked, and setup can fail at that limit.

**Dana:** Do you need a credential to touch the CAs?

**Imran:** We let the setup component create our certificates, so it uses a setup token to add, view and revoke CAs. An Owner creates one in claude.ai with a lifetime of 1 or 7 days, then revokes it after setup, because a running install doesn't need it.